**Grouping gateway traffic by Claude Code session**

A gateway operator who wants to collect all the API requests from a single Claude Code session doesn't have to open and inspect the request bodies. Each request arrives with a unique identifier for the session that produced it, so grouping on that value is enough. Pairing it with a subagent's ID also allows cost attribution to parallel agents. Claude Code places the session identifier in the `x-claude-code-session-id` header.